The Zoom plugin, a partner-built Claude plugin in Anthropic's knowledge-work-plugins GitHub repository, contains a guide titled "Raw Video Capture Example" at `partner-built/zoom-plugin/skills/meeting-sdk/windows/examples/raw-video-capture.md`. It explains how to capture raw data from Zoom meetings with the Windows Meeting SDK. According to the guide, the SDK provides raw video in YUV420 format, also called I420, and raw audio in PCM format.